**Q: Our Windows developers run Claude Code inside WSL. If I drop the policy into `/etc/claude-code`, is it protected from the user?**

Don't assume so. `/etc/claude-code` is the system directory for managed settings files on Linux and WSL, but on WSL it's user-writable, just as the HKCU registry is.

Look at `wslInheritsWindowsSettings`, which relates to when the Windows managed documents rank above `/etc/claude-code`. It's one of two control keys, alongside `managedSourcesBehavior`, so it isn't a policy key itself.

The same key also affects HKCU on WSL. That registry becomes a source there once the HKLM registry or the Windows managed settings file, `C:\Program Files\ClaudeCode\managed-settings.json`, turns `wslInheritsWindowsSettings` on and the HKCU value sets it as well.